**To pull a service account out of one workspace, do I send `DELETE` to the `/workspaces` collection path?**

No, the workspace ID has to be appended to that path. A Workload Identity Federation (WIF) service account is the non-human identity behind a federated token, and the Claude Admin API manages its explicit workspace memberships in a subresource. To remove one, send:

```
DELETE /v1/organizations/service_accounts/{service_account_id}/workspaces/{workspace_id}
```

The collection path, `/v1/organizations/service_accounts/{service_account_id}/workspaces`, is where `GET` and `POST` go. One level up, `/v1/organizations/service_accounts/{service_account_id}` addresses the account itself, which you read with `GET` and update with `POST`. All of these requests need the API version header and an `org:admin` OAuth access token.